One audience applies to every host of a credential that sends Google Cloud ID tokens through the self-hosted Agent Proxy for Claude Code. It is either the value typed into **Audience** on claude.ai or, when that field is blank, the URL of the first host. A host with no listed audiences accepts only its own URL, so a host with a different URL needs the shared value added in the `audiences` field of the `gcp_id_token` secrets file entry. A host that has audiences listed already needs it added too. The credential type with this field is **GCP workload identity IAP**.